The datapack-builder skill, part of the Investment Banking plugin in Anthropic's financial-services GitHub repository, builds financial data packs as Excel workbooks. It tells Claude to use a standard 8-tab structure unless explicitly instructed otherwise. The tabs, in order, are:

1. Executive Summary
2. Historical Financials (Income Statement)
3. Balance Sheet
4. Cash Flow Statement
5. Operating Metrics
6. Property/Segment Performance (if applicable)
7. Market Analysis
8. Investment Highlights